Search trends and keyword volumes on Pinterest, performance and targeting reports, and the review status of ads and shopping ads are all listed for one component of a Claude marketplace plugin. Pinterest ad accounts, campaigns and ad groups appear in its description too. The plugin is Social Ads by OG, and the component is called `pinterest-ads`.